`research-start` is a skill in the legal-clinic plugin, titled "Claude for Law School Clinics", in Anthropic's GitHub repository anthropics/claude-for-legal. Given a legal issue, it produces a research roadmap made up of statutes to check, case law areas to investigate, regulatory frameworks and Westlaw search terms. Its own description calls these "Leads and frameworks, NOT authoritative citations" and adds that students verify and develop everything.